**Claude goes from tool call to tool call without a recap**

*Agent on the Claude API calls a tool, then moves on. No explanation of what it did. Fix?*

Ask for the summary in your prompt. Claude's latest models (current models include Claude 4.6 and later and Claude Haiku 4.5) are less verbose than earlier generations. One consequence is that they might skip the verbal summary after a tool call and jump directly to the next action. When you want more visibility into the work, add an instruction like this:

```text
After completing a task that involves tool use, provide a quick summary of the work you've done.
```

This wording requests a short recap once a task involving tools is finished. Some models differ from the general defaults, so check the prompting guide for your specific model as well.